An `rbac_group` object describes one Claude Enterprise group in the Admin API. `GET /v1/organizations/rbac_groups` returns these objects inside `data`, next to `has_more` and `next_page`:

```json
{
  "data": [
    {
      "type": "rbac_group",
      "id": "rbac_group_01UvWxYzAbCdEfGhIjKlMn",
      "name": "Engineering",
      "source_type": "direct",
      "role_ids": ["rbac_role_01CdEfGhIjKlMnOpQrStUv"],
      "created_at": "2026-03-18T10:01:42Z",
      "updated_at": "2026-05-02T08:55:09Z"
    }
  ],
  "has_more": false,
  "next_page": null
}
```

Group IDs begin with `rbac_group_`, and the entries of `role_ids` begin with `rbac_role_`. Besides those, each object holds its `type`, `name`, `source_type` and two timestamps.